`client_secret` is the alternative credential that a confidential client can use in Claude Platform OAuth (beta). It goes in the request body and takes the place of two parameters, `client_assertion_type` and `client_assertion`, which otherwise carry a JWT from the developer's identity provider. The authentication portion of a JSON body then looks like this:

```json
{
  "client_id": "<your client ID>",
  "client_secret": "<your client secret>"
}
```